Neither the model nor the worker that runs an agent's shell and file tools is given the agent's signed identity token by a self-hosted Claude Managed Agents server. This holds for both MCP server entry fields that send the token, `auth` and `agent_token_header`. Should the MCP server send the token straight back in an answer, the Managed Agents server swaps it for the marker `[agent token removed]`.